`speed: "fast"`, the fast mode setting, can be accepted by Claude Opus 4.6 while the request runs at standard speed. For that reason, code written for Claude Opus 4.6 might still be sending it. After a move to Claude Opus 5.6, the same requests are billed at premium prices wherever that model has fast mode. Remove `speed` to stay at standard speed.